On a dual-stack host, one with both IPv4 and IPv6 addresses, Anthropic picks the IPv4 address when it asks for a verdict. A host with only IPv6 doesn't qualify, because IPv4 is mandatory. Writing an IPv6 address directly as the URL's host gets the URL refused, and so does writing `localhost`. These addressing rules apply to the endpoint of an Inference hooks integration, the HTTPS server that a Claude Enterprise organization runs; other organizations don't have Inference hooks.